Usage analytics in Claude can be viewed by different roles depending on the plan. On Enterprise plans, Admins, Owners and the Primary Owner have access. On Team plans, access is limited to Owners and the Primary Owner, which leaves Admins out. The User role cannot view usage analytics on either plan.